What happens to customer records once a marketing agency's contract ends? An operations director searches the draft and finds nothing about when the agency must get rid of them.

The compliance-check skill in Anthropic's legal plugin covers this in its checklist for Data Processing Agreements (DPAs). On termination, the processor should delete or return all personal data, and the choice between the two belongs to the controller, in this case the director's company. The processor should also delete existing copies unless legal retention is required.

An unspecified deletion timeline appears among the skill's common DPA issues, with the risk that data is retained indefinitely. The skill's standard position is to require deletion within 30-90 days of termination, which gives the director a concrete range to propose through counsel. The skill assists with legal workflows but does not provide legal advice.